**Q: Where does onboarding sit among the Claude for Manufacturing skills, and how is it measured?**

The `onboarding` skill describes itself as not part of a skill chain. It is the utility that every chain depends on. The configuration it captures, such as shift rules, vocabulary and sites, keeps the plugin's other skills from hard-coding assumptions or re-asking the same questions on every run. Every configurable value in the plugin has its home in onboarding, and nine other skills read what it produces. Its stated metric is adoption and setup quality, and it has no plant metric.